Sign-ins, sign-outs, and some setting changes are written just once, for the parent organization, yet an integration whose key covers a single linked organization can still read the ones that apply to it. The Compliance API Activity Feed makes that possible by recording a further entry per linked organization concerned, with a separate `id` and the receiving organization in `organization_id`. Such an entry is called a copy.